An engineer at a handmade-crafts marketplace has thousands of sellers writing their own product descriptions. A colleague suggests tagging each seller's text with that seller's name, and letting a few long-standing sellers' text reach the model unwrapped.

The marketplace rules in the commerce-merchant-operations skill, part of the commerce-builder plugin in Anthropic's anthropics/commerce-agents repository, take neither step. Many sellers' content goes through the one fence. There is no per-seller label, and there is no seller whose text escapes the fence. In the reference merchant agent, the fence is the wrapper around tool output: every tool result comes back inside `MERCHANT_FENCE`, in `merchant_agent/fencing.py`. The engineer should keep that single fence for all sellers and grant no exemption, however established a seller is.